**Two checks before sending `tags`**

Names and values both have to pass when you set project tags through the Claude Admin API (beta). Every value must follow the rules for values, and one that doesn't produces a `400` error coded `invalid_tag_value`. Every name must be identical to the `key` of a tag key that your organization has, and listing the tag keys gives you those names. A close but inexact name ends in a `400` error coded `unknown_tag_key`.